`run_tests`, the slow tool in Anthropic's async tool loop tutorial for the Claude Messages API, begins its output with the name of the package under test. It illustrates a rule for async tools, which run in the background and report late: the output should repeat whatever identifies the work. The rule covers errors as well as successful output. The tutorial's Python cleanup follows it when it stops a call, building the content as `f"{packages[tool_use_id]}: {stopped_text}"`, where `packages` maps call IDs to package names and `stopped_text` says that the call was stopped.